"I'm preparing for our board meeting and need to show how our growth compares to the broader economy." An opening line like this puts the goal first. The request can continue by naming sources (Q1-Q4 2025 board decks, plus GDP growth and inflation from FRED for the same quarters), asking for a comparison chart, and saying to save the chart and a summary to a desktop folder. Goal, sources, data boundary, deliverable and save location make up a good Claude Cowork brief, given as to a capable colleague before letting Claude run.